**Q: New to this. With an MCP tunnel on several Docker Compose machines, what counts as the "first host"? Does each machine get a certificate of its own?**

For a Claude Enterprise MCP tunnel, the first host is simply the Docker Compose host that you set up before the others. It is the machine that ran the setup component, with one exception: if you use your own server certificate, it didn't run setup.

Any Docker Compose host that joins the tunnel later is called an added host. An added host uses the first host's server certificate and the first host's certificate authority (CA). Keep track of which machine is the first host, since it is where the added hosts get their certificate files.